**Q: I've been told every agent instance needs its own credentials and that none of them belong in config files. True?**

True on both counts, according to Anthropic's "Zero Trust for AI Agents" guide. It calls the first practice credential isolation: each agent instance has unique credentials. With a shared secret, a single theft gives attackers the combined access of every agent using it, and revoking that secret disrupts all of those agents. Per-agent credentials contain that damage and enable granular access control and accurate incident investigation.

On storage, the guide says credentials should never appear in code or configuration files. Inject them at runtime from secrets management systems that log access and support emergency revocation.